Client code that answers tool calls has to work differently once a Claude Managed Agents session lets its agent stay active during those calls. That change comes with the benefit: the agent goes on with its work and replies to messages even as tool calls are running. The capability is called async tools, part of the Managed Agents beta. A developer enables it by creating the session with `async_tools` (Java and PHP `asyncTools`, C# and Go `AsyncTools`) set to `{"type": "enabled"}`.